**Moving code off the Claude Code SDK packages**

Code written against the Claude Code SDK packages has a documented path forward: it can be migrated to the Claude Agent SDK, the library that embeds Claude Code's agent in a developer's own Python or TypeScript application. A team maintaining such a project, and wanting to switch it over, should look in the Claude Code docs under the Agent SDK for the page called the Migration guide, which is written for this change.